In the Claude Compliance API activity feed (`GET /v1/compliance/activities`), `claude_chat_updated` records that a chat's metadata, such as its name or model, was updated. `claude_chat_id` holds the tagged ID of the updated conversation. `claude_project_id`, which is optional and nullable, holds the tagged ID of the project the chat belongs to, if there is one, for example "claude_proj_01HX...". The optional `acted_through` field names software known to have made the update on the actor's behalf.

```json
{
  "type": "claude_chat_updated",
  "claude_chat_id": "claude_chat_01HX...",
  "claude_project_id": "claude_proj_01HX..."
}
```